`StopReason`, from `anthropic::types::messages`, describes how a Claude API reply ended. The beta Rust SDK wraps it in an `Option` as `message.stop_reason`, so match arms use `Some(...)`. `Some(StopReason::Refusal)` signals that the model refused, and `message.stop_details` has the details. `Some(StopReason::MaxTokens)` signals a reply that was cut off, which calls for a higher `max_tokens`. Match on it before using `message.text()`.

```rust
use anthropic::types::messages::StopReason;

match message.stop_reason {
    Some(StopReason::Refusal) => eprintln!("Refused: {:?}", message.stop_details),
    Some(StopReason::MaxTokens) => eprintln!("Cut off: raise max_tokens"),
    _ => println!("{}", message.text()),
}
```